**What a Compliance Access Key can't do with connector requests**

A Compliance Access Key with `read:compliance_org_data` can read from the Admin API's beta Connectors API while the Compliance API is on, but it can't act on a Claude Enterprise organization's connector requests. Approving a request, denying one, setting a block and removing a block are all beyond it. Each of those writes needs an Enterprise Admin API key with the write scope for connector requests.